**Claude Code says a thread ID belongs to another repo's PR. What now?**

*Asked Claude to answer review comments on my pull request and got `a thread ID in this reply belongs to another repository's pull request`. Fix?*

Ask Claude to look up the review thread's ID again. The message tells you that an ID used in the reply points to a pull request in a different repository, so the reply needs an ID that was fetched afresh. A prompt like this works:

```text
Look up the review thread's ID again, then send the reply.
```

The recovery is the same in the Claude Code CLI, the Desktop app and cloud sessions, because all three wrap the same CLI.